Lost track of the `id` for a Google Cloud bucket that your organization already registered for Enterprise Frontier Safeguards (beta) customer-owned storage? Registering the same bucket a second time fails, with `storage_already_registered` in `error.details.error_code`. The existing External Storage, Anthropic's record of that bucket, is the one to keep using. Look it up and take its `id` with this Admin API request:

```
GET /v1/organizations/external_storage
```